Several candidate projects can grow from a single fixed choice. Holding a parameter X constant, a scientist might pair it with A and B1, with A and B2, or with C and B1, and each of the three combinations has an outcome of its own. The Parameter Fixation Strategy skill, part of scientific-problem-selection in Anthropic's bio-research plugin, calls this family of projects built around one shared fixed parameter a "Project Ensemble."